An IT administrator is writing an internal inventory of what each add-on brings to Claude, and he needs to know how many tools the NetSuite connection has and how to recognize them. The NetSuite listing in the Claude marketplace (claude.com/marketplace/plugins/oracle-netsuite) names 17 tools, and every name begins with the prefix `ns_`, so they are easy to pick out. His inventory entry copies them in the listing's order:

```
ns_createRecord
ns_getRecord
ns_getRecordTypeMetadata
ns_updateRecord
ns_getSubsidiaries
ns_listAllReports
ns_runReport
ns_listSavedSearches
ns_runSavedSearch
ns_runCustomSuiteQL
ns_getAccountingBooks
ns_getAccountingContexts
ns_getNexusIds
ns_getSuiteQLMetadata
ns_selector_app
ns_report_filters_app
ns_prompt_library_app
```

Counting the lines gives 17, from `ns_createRecord` at the top to `ns_prompt_library_app` at the bottom. The listing connects Claude to NetSuite data for analysis and insights.